**Our employees don't have Google identities, so I've been told Vertex sign-in from Claude Desktop is off the table. True?**

No. Claude Desktop on 3P supports Workforce Identity for Vertex, in which users authenticate with your own identity provider (IdP). The switch is `inferenceVertexWorkforceAudience` ("Workforce Identity audience", a string, since 1.10628.0), which takes the workforce-pool provider audience. Once it is set, sign-in uses your IdP plus a GCP STS exchange instead of a Google identity. The IdP itself is described in `inferenceVertexWorkforceOidc`.

The audience key is consent-required: if a bootstrap server delivers it, the user must approve it first, unless machine-scoped device management set that server's address (`trustBootstrapDelivery` overrides this default). MDM profile, local configuration file and Enterprise Admin Console values need no approval.